**Q: We treated `duration` as milliseconds in our browser executor for Claude, and pauses end instantly. What's the unit?**

Seconds. Two members of the Claude API's browser use tool (`browser_toolset_20260801`) take `duration`, and both allow 0 to 30. The `wait` member simply pauses for that many seconds. The `hold_key` member also takes `text`, naming the key or chord to keep held for that time. An input of `{ "duration": 2 }` to `wait` therefore means a two-second pause. Your executor, the code in your application that carries out each call, is responsible for the limit: Claude is told about the 0 to 30 range, but the API won't reject a value outside it, so validate before sleeping or holding.